Leaving a field out of an update does not undo an override on a Slack channel or workspace, because omitted settings retain what they hold. Handing the setting back to inheritance takes an explicit value, and doing so can widen where Claude speaks: removing a stored `false` may switch Claude on, and removing a `restrict` guest policy may allow replies with a Slack guest present. In the Claude Tag API, a beta for Claude Enterprise organizations only, that explicit value is `null` (Python: `None`).